**Q: Claude Code shows me a notice about a model at launch and then runs on an older one. I'm on Google Cloud's Agent Platform with no model configured. How do I get rid of it?**

The notice means that you haven't pinned a version and the default model isn't available in your Agent Platform (formerly Vertex AI) project. Claude Code then uses an earlier model version for that session, or switches to a Sonnet model if no Opus version is available. You have two fixes. Enable the model that the notice names, or pin a version of that model with the matching `ANTHROPIC_DEFAULT_*_MODEL` environment variable. For an Opus model, a pin looks like this:

```bash
export ANTHROPIC_DEFAULT_OPUS_MODEL='claude-opus-4-8'
```